**Chapter passage: how a session finds its configuration**

A session in Claude Managed Agents is a stateful interaction with an agent that was created beforehand. The agent holds the model, system prompt, tools, MCP servers and skills, and it accumulates numbered versions as it is updated. When a session is created, its `agent` parameter answers two questions: which version to start from, and whether anything should differ for this session alone. The parameter has three forms, shown here with the Python SDK.

The shortest form is the ID as a string. It resolves to whichever version is the latest when the session is created.

```python
session = client.beta.sessions.create(
    agent=agent.id,
    environment_id=environment_id,
)
```

The second form is an object whose type is `agent`. Its `version` is an integer, and the session is pinned to exactly that version.

```python
session = client.beta.sessions.create(
    agent={"type": "agent", "id": agent.id, "version": agent.version},
    environment_id=environment_id,
)
```

The third form is an object whose type is `agent_with_overrides`. It starts from a stored version and swaps out selected parts of the configuration for a single session. The object carries `id`, may carry `version` (leaving it out means latest, the same default as the other two forms), and accepts any of five fields: `model`, `system`, `tools`, `mcp_servers` and `skills`. Typical uses are trying a different model or granting one session an extra tool, and neither requires a new version of the agent.

The first two forms run a stored configuration as it stands and differ only in how the version is chosen. The third can choose its version either way and then changes the result for that one session.